**Handoff note: two open items on our Claude API clients**

Tomasz, I'm moving to the payments team on Monday. Two tickets pass to you.

**Ticket 1: refusal fallback in the Rust worker.** We want handling that takes over when a request is refused. I spent an afternoon searching `https://github.com/anthropics/anthropic-sdk-rust` for a sample, so save yourself the time: Rust is the one Anthropic SDK whose repository carries no refusal-fallback or `fallbacks` examples. Its `examples/` directory does exist and holds other runnable programs. In the remaining seven languages, the samples show a server-side parameter named `fallbacks`, and the client-side ones rely on middleware registration. Those names describe what the other languages' examples demonstrate, and I have not confirmed any Rust syntax for either approach. The Rust repository lists method signatures in `api.md`.

**Ticket 2: the Python reporting job is still on SDK 0.x.** Before you schedule the move to 1.x, pull two details from `MIGRATION.md` in `anthropic-sdk-python`: the new minimum Python version and the upgrade command. Both are stated there in addition to the breaking changes. Compare the minimum with the interpreter on the reporting host first.

You will meet the upgrade guidance in two forms. The claude-api skill that our coding assistant uses bundles `{lang}/claude-api/sdk-upgrade.md` (`{lang}` is the language directory), which is the executable form. The change list in the SDK's GitHub repository is the authoritative form. Should the assistant's steps conflict with the repository guide, follow the repository guide.

Message me if either ticket is unclear.

Lena